**Comparison: three ways a claude.ai login interrupts Claude Code Remote Control**

Remote Control in Claude Code relies on short-lived connection credentials, which Claude Code gets and renews through the claude.ai login saved on the machine. Three situations follow from that dependence, and each has its own message.

**The login is gone or no longer accepted.** When claude.ai refuses the saved login, or none is left, Claude Code stops Remote Control until you sign in again. This can happen while the connection is being set up or at a later renewal. One such line reads:

```text
Remote Control disconnected — Claude.ai login was rejected — run /login, then /remote-control
```

**The account changed.** Signing in to a different claude.ai account or organization outside the Claude Code session, such as with `/login` in another terminal, produces a line beginning `Remote Control disconnected — signed-in claude.ai account or organization changed on this machine`. The local session continues without Remote Control.

**A server can't renew.** The `claude remote-control` command runs a server, and its terminal shows `Remote Control could not renew this computer's connection` when the claude.ai login can't be used to renew the connection's credential ahead of expiry. The final sentence of that warning states either the time the credential has left or that it has already expired.

If the server is still unable to sign in after the credential has expired, it stops with an error containing `Poll: Authentication failed (401)`. To get it running, follow the sign-in instruction in the warning's second sentence, then run `claude remote-control` again in the terminal where the server stopped.